A Claude Code plugin agent that fails to get dispatched may have a `description:` that names the wrong trigger scenarios, body scenarios that miss the wording users really type, or a rival agent that is more specific and wins the routing decision. The remedy has two parts: the body's scenarios are added to or expanded, and the summary in `description:` is tightened. This checklist and fix appear under "Agent not triggering" in the agent triggering guide of the plugin-dev plugin's agent-development skill.